Lawyers in one department often do quite different jobs, and a general counsel planning a rollout asks whether everyone on her team would get the same generic setup or something shaped to each person's work.

Anthropic's answer for Claude is a set of 12 practice-area plugins, one per legal role. The plugins package the tasks lawyers run most. They sit on top of Claude's legal MCP connectors, the more than 20 links between Claude and software such as contract lifecycle systems, research platforms, document management and e-discovery. The two layers do separate jobs: the connectors reach the legal software, and the plugins bundle the frequent tasks of a role. The general counsel can therefore plan by role, matching each lawyer to the plugin for that lawyer's practice area.